Tomás maintains the Mac app that a language school's teachers use to run classes over Zoom. He is about to add controls meant only for the person leading the meeting, and he wants to know what to check first.

For the Zoom Meeting SDK on macOS, the partner-built Zoom plugin for Claude, in Anthropic's knowledge-work-plugins repository, puts it in one sentence: "Confirm auth/signature and role alignment before host actions." Host actions are operations performed with host privileges, and the plugin lists handling start/join flows with those privileges among its common macOS questions.

Two checks come ahead of the teacher controls. Tomás confirms the auth/signature, which is the app's authentication and signature, and he confirms that the role lines up. He moves on to host actions once both are confirmed. The advice appears in `skills/meeting-sdk/references/macos.md`, which names `../macos/SKILL.md` as the starting point.